**What does ASAPP expect to happen to human customer service jobs, and how fast?**

ASAPP envisions those roles evolving. As Anthropic's case study describes it, the company, which uses Claude to power its customer service AI, sees a future in which customer service roles focus on higher-leverage, uniquely human skills while AI handles routine conversations. This is ASAPP's vision, not a reported result, and no timeline is attached. On pace, ASAPP recognizes that organizational adoption takes time even while technology advances rapidly. It holds that a business process transformation involving millions of people requires careful, thoughtful implementation. Michael Griffiths, Senior Director, Data Science at ASAPP, said, "Claude fundamentally changes what's possible in automated customer care."